**Q: My understanding is that Runway Agent only uses Runway's own generation models, and that I choose which one for each job. Is that correct?**

Both parts are mistaken, going by Runway's listing on the Claude Marketplace. The listing says Runway Agent, the Claude-powered agent in the Runway Creative platform, picks the best image, video and audio model for each job. The pool it chooses from includes Runway's own models and models from other leading labs. Selection is the agent's task, and the listing says it does this "so you don't have to." The description of the chosen model as the best one for the job is the listing's claim, made under the heading "The right model for every task."